At a makerspace, a Python script on a workshop kiosk prints answers from Claude Opus 5.6 as they arrive and always stores them in the chat history, even the ones that break off.

Those may be streaming refusals, where a safety classifier stops the response with no error event. The Anthropic Python SDK exposes the stop reason on the final message:

```python
client = anthropic.Anthropic()
messages = [{"role": "user", "content": "Which glue suits plywood?"}]

with client.messages.stream(
    model="claude-opus-5-6",
    max_tokens=1024,
    messages=messages,
) as stream:
    for text in stream.text_stream:
        print(text, end="", flush=True)
    response = stream.get_final_message()

if response.stop_reason == "refusal":
    messages.pop()
    print("\n[This response was stopped. Try rephrasing your message.]")
else:
    messages.append({"role": "assistant", "content": response.content})
```

`get_final_message()` runs after the text loop. On a refusal, `messages.pop()` drops the user turn, which would otherwise keep drawing refusals from the same model, and the kiosk prints a notice. Any other stop reason leads to saving `response.content` as an `assistant` message.